**The unified Claude experience in Claude Enterprise**

Claude chat and Claude Cowork used to be a choice that a team member made before starting work with Claude. The unified Claude experience removes that choice. Chat and Cowork are one Claude on web, desktop, and mobile, and a single conversation can hold either a quick question or a full project handed over to Claude.

Anthropic announced on October 23, 2026 that this experience was generally available for Claude Enterprise plans. Enterprise was not the first to receive it: chat and Cowork had come together for Pro and Max plans in September. An editor's note on the announcement explains that its mentions of Max from before October 30, 2026 include what are now the Max and Ultra plans.

Every conversation opens as a chat. If the request is a simple question, it still gets a quick answer. The behavior changes when a task needs to run code or work with files. At that point Claude carries on in the cloud and hands back the finished product, which may be a document, an analysis, or a deck. The person does not have to decide in advance which kind of request they are making.

Five kinds of existing material carry over to the unified experience:

- chats
- projects
- connectors
- skills
- plugins

An Enterprise team that had built up any of these before the change therefore finds them in the combined product.